A retired schoolteacher in Jaipur has a paper gas bill on the table and no idea how to begin looking it up in Claude. His granddaughter has added MyBills AI, a plugin from the Claude marketplace that checks Indian household bills in the chat.

He can start in either of two ways. One is to type the kind of bill or the name of the company, for example Electricity, Water, Gas or Airtel Postpaid. The other is to attach a photo or a PDF of the bill. After that, MyBills AI presents a numbered list, and he picks his company from it. The last step is to send the number printed on his bill. For this gas account, typing "Gas" or attaching a snapshot of the paper would each get him started.